**Tightening the Claude Code sandbox from the Enterprise Admin Console**

Sandbox restrictions written in the Enterprise Admin Console's **Claude Code** JSON do nothing until something else starts the sandbox. It can be turned on by the console's **Allowed egress hosts** field, by managed settings on the computer, or by the developer's own settings, but never by that JSON. With the sandbox running, Claude Code honors a list of denied reads in `sandbox.filesystem.denyRead`, denied writes in `sandbox.filesystem.denyWrite`, and denied domains in `sandbox.network.deniedDomains`. It also honors the value `false` for `sandbox.allowUnsandboxedCommands` and `sandbox.autoAllowBashIfSandboxed`.